# Worked example: a spending review with the Anthropic Rust SDK

An organization admin wants cost data on hand before reading the organization's spend limit increase requests. The script is written in Rust with the Anthropic Rust SDK (anthropic-sdk-rust), and every call it makes is a beta `GET` request under `client.beta().organization()`.

The script opens with the three cost resources under `analytics()`:

```rust
// cost_params: CostListParams
client.beta().organization().analytics().cost().list(cost_params).await

// report_params: CostReportListParams
client.beta().organization().analytics().cost_report().list(report_params).await

// user_params: UserCostReportListParams
client.beta().organization().analytics().user_cost_report().list(user_params).await
```

Awaiting the first call gives `Page<BetaAnalyticsCostItem>` from `GET /v1/organizations/analytics/cost`. The second gives `Page<BetaAnalyticsCostReportTimeBucket>` from `GET /v1/organizations/analytics/cost_report`. The third gives `Page<BetaAnalyticsCostUsersItem>` from `GET /v1/organizations/analytics/user_cost_report`. Because the three pages hold three item types, the script has a separate printing function for each. On both report resources, `list` is the only method available.

Next come the increase requests, which sit under `spend_limits()`:

```rust
// list_params: IncreaseRequestListParams
client.beta().organization().spend_limits().increase_requests().list(list_params).await

// retrieve_params: IncreaseRequestRetrieveParams
client.beta().organization().spend_limits().increase_requests().retrieve(retrieve_params).await
```

The `list` call reads `GET /v1/organizations/spend_limit_increase_requests` and produces `Page<BetaSpendLimitIncreaseRequest>`. When the admin picks out one request, `retrieve` reads `GET /v1/organizations/spend_limit_increase_requests/{spend_limit_increase_request_id}` and produces a single `BetaSpendLimitIncreaseRequest`. The item type is the same in both calls, so one printing function serves the list and the single request.